A game studio's build-status tool reaches Claude Enterprise through an MCP tunnel. At deployment, the platform engineer handed the tunnel a ready-made server certificate, and the certificate authority (CA) that signed it expires soon. He's unsure which set of steps is his.

What he supplied decides it. A supplied server certificate calls for the procedure named "Replace the CA of your server certificate". On Helm the sign is `serverCertSecret` in the values; on Docker Compose there is no `setup` service. Every `kubectl apply` or Kustomize install also uses this procedure, with the Helm steps.

Preparation has to be finished before the first step. He needs a terminal with OpenSSL 3 and access to each install, the chart version and digest for any `helm upgrade`, an Owner of the organization, and room for one more CA under the tunnel's limit of two.